# Decision guide: campaign or entry ID for a Zoom Virtual Agent web integration

Developers who use the partner-built Zoom plugin for Claude, published in the GitHub repository anthropics/knowledge-work-plugins, will find a Virtual Agent web example titled "Campaign and Entry Patterns". It describes three patterns: Campaign-First, Runtime User Context Refresh and Entry ID Fallback. The questions below sort out which one applies.

**Are you starting a web integration with no special constraints?** Choose the Campaign-First Pattern. It is the one that the plugin labels "Recommended", and entry ID is positioned as the fallback rather than as an equal alternative.

**Does your flow require collecting data before the chat begins?** That requirement alone does not call for an entry ID. The plugin's rule has two parts, and both must hold: "Use entry ID only when your flow requires pre-chat data collection that cannot be handled in campaign configuration." If campaign configuration can handle the collection, the condition is not met and the campaign approach remains the recommendation. If it cannot, the Entry ID Fallback Pattern applies.

**Do you need to refresh user context at runtime?** The plugin covers this with the campaign SDK object, `window.zoomCampaignSdk`. An async handler for the `zoomCampaignSdk:ready` event first checks whether a `waitForReady` method exists, awaits it if so, and then calls `updateUserContext()`:

```javascript
window.addEventListener('zoomCampaignSdk:ready', async () => {
  if (window.zoomCampaignSdk.waitForReady) {
    await window.zoomCampaignSdk.waitForReady();
  }
  window.zoomCampaignSdk.updateUserContext();
});
```

When `waitForReady` is absent, the handler skips the wait and goes directly to the update call.